Dispatch memory and chats are not migrated automatically after the retirement of Dispatch in Claude Cowork, which Anthropic's changelog announced on December 11, 2026. Where a user's organization allows it, there are two ways to keep the data. On any plan, the user can download the Dispatch memory, chats, and task list. On Pro, Max, and Ultra plans, the user can instead copy them to a private project.